Inspecting or rewriting a tool's error content in PHP before Claude gets it calls for a manual approach. In the beta tool runner of Anthropic's PHP SDK, an exception raised in the `run` closure (the code that implements the tool) goes to Claude automatically as a tool result flagged `is_error: true`. The runner currently offers no view of results ahead of the moment they are appended. The way to examine or substitute the content is the manual pattern built on `pushMessages()`.